**The waiting limit that follows `end_turn`**

This limit is set by the application, and it caps the wait for results after Claude ends its turn with async tool calls still running on the Claude API. An async call is a custom tool call that was answered with a running result and whose output is still due. The limit should be longer than the application's slowest tool takes. When it passes, the application ends the calls that are still running. No wait call is open in this situation, since Claude ended its turn without calling a tool.